To finish a recipe website over the weekend, Tomás plans a shortcut: he'll paste his secret credential into the page's JavaScript and have each visitor's browser ask Claude for ingredient substitutions.

He should not ship this. Requests to the Anthropic API should never be made directly from client-side code, meaning code that runs in a user's web or mobile app. Each request needs a secret API key for authentication, and placing that key in client code creates a serious security vulnerability. Anyone could extract the key and make unauthorized requests with it.

The fix is to take the key out of the browser code and store it securely on a server that Tomás runs. The recipe page sends its question to that server, and only the server contacts the Anthropic API.